For Claude to click, type and browse safely through the computer use tool on the Claude API, five things must be in place: something to draw the screen (a virtual display), a graphical interface (a desktop environment), programs for completing tasks (applications), code that executes requested actions (tool implementations), and a program that relays actions and results (an agent loop). Together these make up the sandboxed computing environment, which is a requirement of computer use.